**New to this. Which terms apply if I turn on the CoCounsel Legal connector in Claude, and when have I actually agreed to them?**

Two sets of terms govern use of the Thomson Reuters CoCounsel Legal connector. The first is your organization's agreement with Thomson Reuters for CoCounsel Legal, called the "Agreement." The second is the set of terms on the connector's listing page in the Claude marketplace, called the "Usage Terms."

Acceptance happens through action. By installing, enabling, or using the connector, you accept these terms, and you accept them for your organization. Any one of those three steps counts, so enabling the connector is acceptance even before you use it. If you do not accept the terms, the listing instructs you not to use the connector.